**What does "dynamic filtering" actually do?**

*A teammate says the newer Claude API web tools spend fewer tokens thanks to dynamic filtering. I've shipped plenty of search pipelines but haven't met this term. What is the mechanism, and who gets it?*

With dynamic filtering, Claude writes and executes code that filters search results before they reach the context window, the material that the model reads while answering. This improves both accuracy and token efficiency.

Two conditions apply. The tool version must be `web_search_20260209`, `web_fetch_20260209` or later, which covers `web_search_20260318` and `web_fetch_20260318`. The model must be Claude 4.6 or later, with the Fable and Mythos models included. The earlier `web_search_20250305` version works without dynamic filtering.